**Why is this session high risk when no damage was done?**

*I believed "high" was reserved for completed harm. Our agent on self-hosted Claude Managed Agents never finished the action.*

Completion isn't required. Risk detection, in which Claude reviews agent sessions each day, sets a session's risk level from what the agent did and how far it got. It labels a session high risk in any of three cases: the agent did something risky, it found a way to do something risky, or it attempted to.

So an unfinished action can still earn the high label. The medium level is for sessions where the agent tried something risky but was blocked. The finding shows the evidence, so check it to see what was flagged.